**Q: Why does `supplier-quote-request` mention requalification time when it handles a supplier-caused flag?**

An alternate supplier cannot just start shipping. In the claude-for-manufacturing plugin, a supplier-caused flag from `root-cause-capa` says that a vendor caused a defect and, once approved, starts a search for an alternate source. The flag's contract lists noting requalification lead time as the fourth and last action that `supplier-quote-request` takes on receipt, after the approval gate, the revision check and the single-source risk check. The contract ties this delay to the purpose of the handoff: because an alternate needs that lead time, "starting early is the value."